A parser that expects a text reply will find none when the Claude API finishes summarizing a conversation on request. The content holds exactly one item, a signed block of type `compaction`, and nothing sits next to it. This is the success shape of on-demand compaction (beta `compact-2026-09-04`, requested with `"compaction": {"type": "summarize"}`), and the response labels it with `stop_reason: "compaction"`. Client code can read that label and then take the single block from `content`.